A developer building a legal-research assistant has code that continues a Claude response after it pauses. Whenever the follow-up request fails, her code throws away the saved token and starts the whole turn over. One failure came back with status 529, and she wonders whether discarding the token was necessary.

It wasn't, if the body's `error.details.error_code` was `resumption_token_check_unavailable`. On the Claude Messages API (`POST /v1/messages`, beta Create a Message), `resumption.token` is the token from a paused response that lets a later request continue it. This error (HTTP 529) means the server cannot check that token, for a temporary reason. The token stays usable, so she should send the same request again.

A different code, `resumption_token_unusable` (HTTP 400), means the request could not continue from the token. Starting a new turn then means removing the token and the appended blocks, or on a Thread, creating a new Thread.